An architect at an insurance-quoting startup is drawing a vendor diagram. For every cloud route to Claude she wants one box filled in: who actually runs the service, Anthropic or the cloud company?

Claude's cloud platforms fall into two groups. The Anthropic-operated ones include Claude Platform on AWS, Claude Models on Google Cloud (Anthropic managed), and Microsoft Foundry, which is on Microsoft Azure. The partner-operated ones include Amazon Bedrock on AWS and Claude Models on Google Cloud (Google managed).

The provider's name alone therefore does not settle her question. AWS has an offering in each group, and so does Google Cloud, where the two names differ only in the parenthetical. She should write the full platform name in every box. Feature availability and timing vary by platform, so each platform's own page tells her what it supports.